**`egress.swap_header_names` and its Compose equivalent**

`egress.swap_header_names` is the self-hosted Claude Managed Agents setting that widens the set of request headers in which the egress gateway, `cma-egress`, replaces a credential's placeholder with the real secret. The Docker Compose stack takes the same list as `CMA_EGRESS__SWAP_HEADER_NAMES` in its `.env` file. Without the setting, the gateway swaps `Authorization` alone. Whenever you write the list, include `Authorization` next to the headers that you add.